An astronomy Q&A app needs a test set of real stargazing questions together with the model's reasoning. Its developer has an idea for a shortcut: since the workspace runs on Enterprise Frontier Safeguards (EFS, in beta), those exchanges already land in the company's bucket, so a parser could pull them out.

No parser will work. What EFS writes there is Sealed Safety Data: prompts, responses, and model reasoning, encrypted in Anthropic's format. The team can't read it, even in a bucket in its own cloud account.

The readable form is a Transcript, a copy of a prompt and response for the team to read, which Anthropic sends to the workspace's Case bucket. The developer should also keep scratch output elsewhere. The only files a team may write to the bucket are its response files, if the bucket receives Safety Cases, and the remaining contents must stay as they are.